**New to Claude tool use in Java. Is there a shortcut for the run-tool-and-reply cycle?**

*My tools are simple lookups. Nothing special has to happen between Claude asking for one and my code running it.*

There is: the Anthropic Java SDK includes a tool runner. It does the two jobs you would otherwise code by hand, which are executing your tools and sending their results back to Claude.

The manual alternative is a loop. You check whether the response's stop reason is `BetaStopReason.TOOL_USE`, run each requested tool, append Claude's reply and the results to the beta `MessageCreateParams.Builder`, and send another request with `client.beta().messages().create(...)`. That loop is the route for developers who need custom control over tool execution. Since you don't, the tool runner fits your case and the loop can be skipped.